# Projects, Versions and Components in the Jira Cloud REST API

The Jira API reference in the jira-api skill of Anthropic's claude-tag-plugins repository describes how Jira Cloud projects are found, created and filled out through the platform API under `/rest/api/3/`.

Existing projects are discovered with `GET /rest/api/3/project/search`. The call accepts `query`, `typeKey`, `categoryId`, `orderBy`, `expand` and `status`, and the status value may be `live`, `archived` or `deleted`. Its response is one page of results in the shape `{values,startAt,maxResults,total,isLast}`.

A new project comes from `POST /rest/api/3/project`. The body holds `key`, `name`, `projectTypeKey`, `projectTemplateKey`, `leadAccountId` and `description`, and `projectTypeKey` is one of `software`, `business` or `service_desk`. Two calls then describe the project's structure. `GET /rest/api/3/project/{keyOrId}/statuses` gives the statuses for each issue type, and `GET /rest/api/3/project/{keyOrId}/role` gives the roles, each paired with a URL for its members.

Versions and components have their own creation endpoints, and their bodies name the project differently. A version, created with `POST /rest/api/3/version`, uses `projectId` along with `name`, `description`, `startDate`, `releaseDate`, `released` and `archived`. A component, created with `POST /rest/api/3/component`, uses `project` along with `name`, `description`, `leadAccountId` and `assigneeType`.

Access can be inspected as well. `GET /rest/api/3/mypermissions` reports the caller's permissions. Its comma-separated `permissions` parameter is required, and it also takes `projectKey` or `issueKey`. Bulk checks go to `POST /rest/api/3/permissions/check` with a body such as:

```json
{"projectPermissions":[{"permissions":["EDIT_ISSUES"],"issues":[10001]}]}
```

A group's membership is listed by `GET /rest/api/3/group/member`, given either `groupname` or `groupId`.